**Five common Zoom Video SDK errors when a Linux bot joins a session**

Five error codes get their own message in the Zoom plugin's Linux Video SDK example. Failed authentication, which calls for checking the JWT token used to join, is `ZoomVideoSDKErrors_Auth_Error`. A wrong SDK key or secret is `ZoomVideoSDKErrors_Auth_Wrong_Key_or_Secret`. Failure to join is `ZoomVideoSDKErrors_Session_Join_Failed`. A session that requires a password gives `ZoomVideoSDKErrors_Session_Need_Password`, and an incorrect password gives `ZoomVideoSDKErrors_Session_Password_Wrong`. The bot handles them in a switch inside `BotDelegate::onError`, after logging the error code and the detail code.

```cpp
void BotDelegate::onError(ZoomVideoSDKErrors errorCode, int detailErrorCode) {
    printf("[ERROR] Error occurred: %d, Detail: %d\n", errorCode, detailErrorCode);
```